**Which identifier selects the channel in a Claude Tag update**

Identifiers that begin with `slch_` are what the Claude API uses to pick the Slack channel whose Claude Tag settings should change. The string goes at the end of the URL, after `/v1/organizations/claude_tag/slack_channels/`, and not in the JSON body. In the beta Update Slack Channel endpoint, which is called with POST, this value is the path parameter named `id`.